An `inputRequests` map in Model Context Protocol (MCP) proposal SEP-2322 (created 2026-02-03, Final, with the current specification authoritative) can hold different request types at once. Its example pairs the elicitation request `"github_login"` with the sampling request `"capital_of_france"`, which uses method `sampling/createMessage` and params `messages`, `modelPreferences`, `systemPrompt` and `maxTokens`. The client answers under the same key with a CreateMessageResult:

```json5
"capital_of_france": {
  "role": "assistant",
  "content": {
    "type": "text",
    "text": "The capital of France is Paris."
  },
  "model": "claude-3-sonnet-20240307",
  "stopReason": "endTurn"
}
```